**Bounded delegation with human judgment**

Work handed to Claude within defined bounds, human judgment reserved for the calls that require it, and a system that gets improved as Claude learns what works: these three habits make up one approach to delegating. A Claude Tag user applies it by stating what Claude owns and which decisions come back to a person. It is also the approach that Anthropic's own teams take with Claude.